The founder of a water filter company has a product page full of specifications, written about "our technology", above a sign-up form with many boxes. The web writing guidance in the `content-creation` skill, part of Anthropic's marketing plugin in anthropics/knowledge-work-plugins, covers landing pages and product pages, and it suggests a rewrite. The page should lead with benefits, not features, and use "you" language that speaks to the reader directly. Jargon is kept to a minimum unless the audience expects it. Every section should answer "so what?" from the reader's perspective, a question he can put to each specification. To reduce friction, the skill calls for fewer form fields, clear next steps and trust signals placed near CTAs, the calls to action.